Client tools go first when Claude directly requests both kinds of tool together. Suppose one group of parallel calls contains a web search (a server tool, run by the API) and a `run_command` call (a client tool, run by your application). The Claude Messages API returns before executing the search, so that your code can do its part. The stop reason on that mixed response is `tool_use`, and the server tool stays waiting.